**Rollout order, please. We have a months-old SDK worker serving custom tools, and we want `always_ask` on one and `auto` on another. Config first or SDK first?**

SDK first. For Claude Managed Agents, the SDK that serves a custom tool has to be upgraded before you set `auto` or `always_ask` on that tool. The rule is the same for both values.

In a self-hosted environment, that is the SDK inside your worker, where tools from `beta_agent_toolset(env)` (Python) or `betaAgentToolset(env)` (TypeScript) are passed to the lower-level `tool_runner()`. Upgrade and redeploy that worker, then change the setting on each custom tool. The `ant` CLI worker is not involved, because its toolset is fixed and custom tools are served by the SDK worker.